# Case study: moving one customer off a pasted API key

A support-tool company runs Claude with API keys that its customers pasted in. It adopts linked billing (beta), under which a customer links its Claude Console organization and Anthropic bills that customer directly. Both methods can be offered side by side, so the company starts with a single customer.

**Groundwork.** An engineer creates an OAuth app in the Claude Console, selects "Bill and link to organizations" under **What the app can do**, and accepts the Linked Billing Terms. On the **Client authentication** tab, she sets up client authentication, an operator service account, and a default workspace. The team adds a "Link your Claude organization" button based on Anthropic's branding samples, creates a user profile for the customer's organization, and publishes the app when it is ready for customers.

**The customer links.** The customer's Admin clicks the button, signs in to Claude, and picks the organization if the email belongs to more than one. After reading how billing works, the Admin sets a monthly spend limit for the app, which is optional once the app is out of testing. The approval page names the app, lists what it asks for, and says that usage is billed under the organization's existing billing terms. The Admin approves and returns to the app.

**The switch.** The company follows a fixed order:

1. Traffic stays on the customer's API key until the connection ID, which the platform holds instead of a key, has been stored.
2. The customer's requests are marked as customer-paid.
3. The stored API key is deleted, and the customer is told about the deletion.

Other customers stay on their keys until the company chooses to move them.